**Okay, I can receive Zoom WebSocket events, but what would an app typically do with each one? Is there a worked example?**

The WebSockets event reference in the Zoom plugin, a partner-built Claude plugin in Anthropic's knowledge-work-plugins repository, has a JavaScript example pairing six events with sample actions. On `meeting.created` it notifies a calendar service. On `meeting.started` it sets the meeting status to `'in_progress'`, and on `meeting.ended` it sets the status to `'completed'` and calculates attendance. `meeting.participant_joined` tracks attendance, `recording.completed` downloads `payload.object.recording_files`, and `user.created` sends a welcome email. The handler for a finished meeting looks like this:

```javascript
'meeting.ended': (payload) => {
  console.log(`Meeting ended: ${payload.object.uuid}`);
  updateMeetingStatus(payload.object.id, 'completed');
  calculateAttendance(payload.object);
},
```

Helpers such as `updateMeetingStatus` and `calculateAttendance` are called in the example but not defined there.